**Q: Can NVIDIA OpenShell add API credentials to a sandbox's outbound requests itself, or does the agent have to hold them?**

OpenShell 0.1.2's supervisor can already inject credentials at egress, according to the ARCHITECTURE.md of the openshell-policy reference (`managed-agents/self-hosted-sandboxes/openshell-policy` in anthropics/claude-quickstarts). It lists these capabilities:

- providers attached to a sandbox;
- endpoints bound to a provider (`credential_binding`);
- placeholders rewritten in headers and query strings, and optionally in bodies and WebSocket messages;
- SigV4 re-signing;
- OAuth token grants, including token exchange with the supervisor's SPIFFE JWT-SVID.

There is also a safeguard on the gateway side: the gateway withholds static credentials from a supervisor that cannot enforce endpoint bindings. The openshell-policy reference itself uses none of this.